**Exercise: sort seven calls after a dropped connection**

A client has reconnected to a Claude Managed Agents session that uses async tools (beta header `managed-agents-2026-04-01`) and has read each thread's events from the start. It collected the custom tool calls and the calls whose `evaluated_permission` is `ask`. Decide what to do with each entry before reading the answers.

- **A:** a subagent's custom call, seen on the subagent's thread and on the primary thread, with a result on the subagent's thread.
- **B:** an MCP call showing `ask`, with a confirmation on the thread that made it.
- **C:** a custom call from a `terminated` thread.
- **D:** a custom call from an idle thread whose latest `session.thread_status_idle` event has `retries_exhausted`.
- **E:** a custom call showing `ask` that the client allowed earlier and never started.
- **F:** a custom call in the client's record of started calls, still running.
- **G:** a recorded custom call whose work was lost.

**Answers**

A counts once, because the primary thread also lists subagents' calls, and it is dropped because the calling thread holds its result. B is dropped: for built-in and MCP calls, a confirmation on the calling thread is enough. C is dropped, since a `terminated` thread accepts no further input. D is dropped too. The client ties the idle event to its thread through `session_thread_id`, and the server closes such calls the next time that thread runs.

E needs running. Allowing a custom tool call doesn't change its `ask` value, so the client executes it and returns a custom tool result without confirming again. F must not be started twice; its result goes out when the work completes. G gets an error result saying that the outcome is unknown.